**We already ship our MCP server as a `.dxt` package. Can a Claude Code plugin use that, or do we need to unpack it into a config?**

There's no need to unpack it. The `mcpServers` key in the plugin manifest, `.claude-plugin/plugin.json`, accepts a packaged server as an MCPB file. The extension is `.mcpb`, and the older `.dxt` extension is accepted too. Set the key to the file's location, which can be a path inside the plugin or an `https://` URL:

```json
{
  "name": "my-plugin",
  "mcpServers": "./servers/db.mcpb"
}
```

You don't write a server name in this form. Claude Code uses the `name` found in the bundle's own manifest as the server's name.